**Where Anthropic's Privacy Policy does not apply**

Anthropic's Privacy Policy has an exception for commercial use. It does not apply where Anthropic acts as a data processor, meaning that it processes personal data on behalf of commercial customers using Anthropic's Commercial Services. In that arrangement the commercial customer is the controller. People who want to know how their personal data is handled in such a case can review that customer's own policies.